Monorepo setups work automatically with CLAUDE.md files because Claude discovers such files in parent directories on its own. That claim comes from the claude-md-improver skill, which belongs to the CLAUDE.md Management plugin in the GitHub repository anthropics/claude-plugins-official. The skill makes the point in its Discovery phase, the step where it finds the CLAUDE.md files in a repository before assessing their quality.